The **Slack** row under **Claude's access > Channels** in the Claude Tag admin settings never displays the **legacy Claude in Slack** marker that flags workspaces and channels still on the earlier version. An admin checking a migration therefore has to open **Claude's access > Channels > Slack** directly and look at the **Advanced** tab. If **Claude Tag version** shows **Legacy (disabled)** there, the admin sets it to **New**.